A scientist who has about 3 hours and wants structured training in approaching research in an AI-fluent way can find it on Claude Academy. The material is divided into 40 lessons, and learners should know in advance that no badge is awarded for completing them. The program carries a beta label and is called AI Fluency for Scientists (beta).